# Code review: an incomplete MCP `DiscoverResult`

**Context.** A weather server targets Model Context Protocol (MCP) version 2026-07-28. The change under review returns this `DiscoverResult`, the object a server sends in reply to `server/discover`:

```json
{
  "supportedVersions": ["2026-07-28"],
  "capabilities": { "tools": {}, "resources": {} },
  "instructions": "get_weather: returns the weather for a city."
}
```

**Comment 1: required fields are missing.** A `DiscoverResult` needs five fields: `resultType` (string), `supportedVersions` (string array), `capabilities` (`ServerCapabilities`), `ttlMs` (number) and `cacheScope` (`"public"` or `"private"`). Three are absent. Only `_meta` (`ResultMetaObject`) and `instructions` (string) are optional, and extra keys are permitted.

**Comment 2: the `resultType` fallback does not excuse this server.** The field tells the client what type of result it received so that it knows how to parse the object. Clients MUST read an absent `resultType` as `"complete"`, but that rule is backward compatibility for servers on earlier protocol versions. A server implementing 2026-07-28 MUST send the field.

**Comment 3: `instructions` repeats a tool description.** The submitted sentence is the text already used to describe `get_weather`. This field is natural-language guidance about the server and its features, which a client can use to improve an LLM's understanding of the tools, for instance by placing it in a system prompt. It should help the model use the server effectively and should not duplicate tool descriptions.

**Suggested replacement**, matching the specification's example, which also reports the server's name and version in `_meta` under `io.modelcontextprotocol/serverInfo`:

```json
{
  "resultType": "complete",
  "supportedVersions": ["2026-07-28"],
  "capabilities": { "tools": {}, "resources": {} },
  "_meta": {
    "io.modelcontextprotocol/serverInfo": {
      "name": "ExampleServer",
      "version": "1.0.0"
    }
  },
  "instructions": "This server provides weather and resource utilities. Prefer `get_weather` for forecast lookups.",
  "ttlMs": 3600000,
  "cacheScope": "public"
}
```